Replaying a session's stored events in the assistant-ui × Claude Managed Agents quickstart should produce the same messages as watching them arrive live, and the code that maps events to messages should be testable. The project's CLAUDE.md credits both properties to one convention, which keeps fetch calls, React and clocks out of that code. The file held to this purity rule is `lib/managed-agents/reducer.ts`.